**Same model, two apps: Claude Fable 5.2 barely touches the subagent tool in my script but delegates all day in our coding product. Bug?**

That difference is expected, because delegation to subagents (helper agents the model starts through a tool) depends on the harness, the task, and the effort level. In Anthropic's testing, Claude Fable 5.2 rarely started a subagent on short tasks with a minimal subagent tool, while it delegated readily in an agentic coding product whose prompts invite delegation. Compare your effort settings too. At higher levels such as `xhigh` and `max`, Anthropic saw Claude Fable 5.2 use subagents in an agentic coding product to review its own work, something Claude Fable 5.1 didn't do on the same tasks.